If a rep, a week or a segment has no row in a Common Room analytics table, its value is zero. A manager's team may also appear split, because each rep is listed under their own team and sub-teams get separate rows; Claude combines them when the manager regards them as a single team. After a 400 error, Claude reads the permitted combination from the message, corrects the request and tries one more time. These rules for `commonroom_query_analytics` come from the manager-report skill of the Common Room plugin.